**Why some Claude for Government audit events have a `null` organization**

An audit event whose `organization_id` and `organization_uuid` are `null` is not tied to any one organization; a change to tenant-wide settings is an example. Such events appear when the request uses a key that covers the whole tenant. Alongside each organization's events, that key delivers tenant-level activity, including single sign-on changes and edits to the list of tenant administrators. It is the tenant-level key for the Claude for Government Compliance API, made in the tenant admin portal.